Everyone on Tomás's team works normally through the company's LLM gateway except one developer, whose Claude Code requests all end in a `400` naming a header value. Weeks ago she had added that value to her environment while experimenting.

She set it through `ANTHROPIC_BETAS`, the variable with which developers add their own `anthropic-beta` header values. Claude Code can retry without a beta value that a `400` rejects by name, but that retry doesn't cover a value Claude Code doesn't recognize. Such a value stays on each request, so her requests keep failing until she removes the entry from `ANTHROPIC_BETAS`.

Tomás should know one more exclusion when he reads the gateway log. A value with its own retry, such as advisor or tool search, isn't handled by this general retry. The gateway sees that capability's own retry instead.